**Admin mailbag: "Other people's settings keep getting in the way of my Claude Tag credential"**

> I manage one Bundle among several. My credential requests get refused, and one that was accepted does nothing. What should I look at?

Four outside factors can be involved. All apply to the Claude Tag API, a beta for Claude Enterprise organizations only.

Start with block entries, and don't stop at your own Bundle. A host or wildcard is refused if it overlaps a block entry for port 443 in any of your organization's Bundles. An overlap on just some methods or paths is enough. Separately, hosts that no credential can reach, such as Anthropic's own, are always refused.

A `409` points to a neighbor in the same Bundle, and it can come from an add or an update. If the neighbor is read-only, meaning that the API can read it but not update or delete it, covering one of its hosts is a conflict regardless of paths. If the neighbor isn't read-only, the conflict arises only when your hosts and path prefixes are identical to its own, ignoring order.

Partial overlaps that pass can still cause trouble. When more than one credential matches, the order of precedence picks the one that Claude Tag sends, and between credentials at the same level you have no say. Check allow entries too: a request matching both a credential and an allow entry can go out without the credential in some channels, so the same requests shouldn't have both.

The idle credential may target requests that domain entries don't cover. The API accepts those hosts, but credentials never apply to such requests. In an Anthropic-hosted environment, that includes GitHub requests and requests from Claude's fetch tool.